**I accidentally pasted my Claude Code messaging token into a chat. If I just quit Claude Code, is it dead?**

Not necessarily. `CLAUDE_CODE_MESSAGING_TOKEN` is the environment variable in which Claude Code exports a token for a session's inbox socket, the endpoint where cross-session messages are delivered. To revoke one that you pasted or uploaded somewhere by mistake, restart the computer that Claude Code runs on. Quitting Claude Code doesn't reliably do the job: sessions can continue running in the background after you exit, so the leaked token may still be usable. A full restart of that machine is the way to revoke it.